**Q: If I run the regulatory-legal `/gaps` command bare, it reports on the outstanding items by how old and how material they are, correct?**

Correct. When `/gaps` is run without `--close` or `--accept`, the skill tells Claude to report the open gaps by age and materiality. `/gaps` is the open gaps tracker in the Regulatory Counsel plugin (regulatory-legal) from Anthropic's claude-for-legal repository, and an open gap is one that has been flagged and not yet closed. Claude is told to read the plugin's `gap-tracker.yaml` file first and then produce the report. As for materiality, the plugin's README says that its cold-start interview learns what "material" means to you. The status-report format is defined in the gap-surfacer reference skill.